A mobile development lead keeps watching her team hand-translate finished designs into code, then rework it to fit house rules and add tests afterward. T-Mobile built something for that stretch of work: NexCode, its in-house AI development platform. Anthropic's December 17, 2026 article described how T-Mobile engineers use Claude within NexCode to move from product requirements and designs to working software more quickly. Claude helps turn the requirements into code that follows T-Mobile's standards, along with unit tests that check each piece works as intended. It also reviews new code as it is written, to catch problems before customers see them. According to the article, this lets teams spend less time on repetitive tasks and more on solving complex problems. T-Mobile's engineers still review and validate AI-generated code.